**Security checks and failure investigation on Ankra**

Tokens, access grants, secrets and image findings are the four areas reviewed when a security pass is run over an Ankra organisation with `/ankra-harden`. A different need arises when a workload, a deployment or an Ankra operation fails: the problem is investigated and a fix is proposed, which is what `/ankra-triage` does. Both commands come with the Ankra plugin, listed in the Claude marketplace for Kubernetes work.